If an `anthropic_access` or `cmek_preserve` event on the Activity Feed lacks a log position, check two things. Was your organization unenrolled from Access Transparency at the time, either before first enrolling or in a gap before re-enrolling? Was the event recorded before your transparency log (beta) existed, as with the older history of an organization whose enrollment predates the log's introduction? Those are the only explanations. An event from an enrolled period after the log's creation should have `transparency_log_leaf_index`.